# Troubleshooting: a Claude Code plugin's dependency "is not in the allowlist"

**Symptom A.** `claude plugin install` refuses to install `deploy-kit`, names a field to set, and prints a message containing:

```
Dependency "audit-logger@your-shared-marketplace" (required by deploy-kit@your-marketplace) is in marketplace "your-shared-marketplace", which is not in the allowlist
```

This form appears when the dependency is declared in the plugin's marketplace entry in `marketplace.json`.

**Symptom B.** The install completes, `audit-logger` is missing, and `deploy-kit` fails to load. This form appears when the dependency is declared in `plugin.json`.

**Cause.** The dependency lives in a different marketplace than the plugin that declares it. Claude Code doesn't install such dependencies by default, so that one marketplace can't silently install plugins from a source the user hasn't reviewed.

**Fix for the marketplace maintainer.** Add the other marketplace's name to `allowCrossMarketplaceDependenciesOn` in the root marketplace, meaning the one that hosts the plugin being installed. In `.claude-plugin/marketplace.json`:

```json
{
  "name": "your-marketplace",
  "owner": { "name": "Your Org" },
  "allowCrossMarketplaceDependenciesOn": ["your-shared-marketplace"],
  "plugins": [
    {
      "name": "deploy-kit",
      "source": "./deploy-kit",
      "dependencies": [
        { "name": "audit-logger", "marketplace": "your-shared-marketplace" }
      ]
    }
  ]
}
```

**Workaround for the user.** The allowlist check skips a dependency that is already installed and enabled at the same scope. Install `audit-logger` from `your-shared-marketplace` first, at the scope you will use for `deploy-kit`, and `deploy-kit` then installs with no allowlist change.